A campsite reservation chatbot has a few backend functions, a weather check among them. The developer needs two things: a way to tell Claude what each function does, and a way to know which one Claude wants to run.

The top-level `tools` array of a Claude Messages API request covers both. Every entry has three parts: a `name`, a `description` and an `input_schema` that declares the arguments.

```json
"tools": [{
  "name": "get_weather",
  "description": "Get current weather for a location",
  "input_schema": {
    "type": "object",
    "properties": {
      "location": {"type": "string", "description": "City name"}
    },
    "required": ["location"]
  }
}]
```

When Claude calls this tool, it responds with a `tool_use` block containing `"name": "get_weather"`. Since the same `name` comes back, the chatbot can map it straight to the matching function.